Turning off thinking is a Claude Platform feature that makes Claude answer with no reasoning first. It is offered only on select models and only through the Messages API, at `/v1/messages` with the `thinking` parameter. A request enables it by setting `thinking.type` to the value the model accepts, either `"disabled"` or `"between_tools"`. Managed Agents doesn't offer the feature: thinking is always on there, and effort is the control to use instead.